The Python MCP Server Implementation Guide is the file `skills/mcp-builder/reference/python_mcp_server.md` in Anthropic's anthropics/skills repository on GitHub. It belongs to the mcp-builder skill, one of the repository's folders of instructions, scripts and resources that Claude loads dynamically for specialized tasks. The guide collects Python-specific best practices and examples for implementing MCP (Model Context Protocol) servers with the MCP Python SDK. Its coverage spans server setup, tool registration patterns, input validation with Pydantic, error handling and complete working examples.